Marcus writes technical books for a living. He discovers a publicly listed Model Context Protocol (MCP) server that hands out full chapters of his latest title without his permission, and he wants to know whether the listing has any rule against this.

The moderation policy of the official MCP Registry at `registry.modelcontextprotocol.io`, which is in preview, removes servers that contain illegal content. That category explicitly covers copyright violations, along with obscene content and hacking tools. A server distributing copyrighted chapters without rights fits the copyright case, so it is the kind of entry the registry takes down even though the policy is otherwise permissive. Marcus should also know that the registry has limited active moderation and offers no guarantees, which is why such a server can still be listed before anyone removes it.